The query corpus, in Anthropic's analytics stack, is historical SQL from dashboards, notebooks and prior analyses. Anthropic's data team reported on June 3, 2026 that giving its analytics agent raw retrieval access to thousands of these prior queries moved accuracy by less than a point, because unstructured retrieval couldn't map a new question to the right precedent. What worked was distilling the corpus into structured per-domain reference docs and reusable analysis patterns described in skills. The team advises treating query history as raw material for curation, not as a source of truth the agent reads directly.